**What does "Input tag 'fallback'" mean in a Claude API error?**

*Getting a 400 about an input tag `fallback` in my messages. Cause?*

The `invalid_request_error` has this shape:

```text
messages.{i}.content.{j}: Input tag 'fallback' found using 'type' does not match any of the expected tags: {tags}
```

Two conditions produce it together. Your conversation history includes a `fallback` block, and the failing request carries no `server-side-fallback` beta. That block type belongs to server-side fallback, the beta feature that retries a refused request on another model, and the API doesn't accept the block without the beta. Send the beta header `server-side-fallback-2026-07-01` on this request and on all others in the conversation.